A build-failure triage bot for a mobile studio parses its helpers' write-ups with regular expressions, and the patterns break whenever a helper phrases its conclusion differently. The helpers also need to run shell commands on the build machine.

Claude Platform's orchestration mode example, where a main agent fans work out to parallel subagents, handles both needs with tools. Subagents receive a `report_findings` tool, so what they discover comes back as structured JSON, not prose. For commands, the example uses `bash_20250124`, the Anthropic-defined bash tool, and runs it locally.

Following that design, the studio's developer gives every subagent a findings tool, reads the JSON it returns, deletes the regular expressions, and executes bash commands on the build machine itself. The Python example sets `BASH_TIMEOUT_SECONDS = 60`.